**Recommended** and **Default** are the two marks that the **Effort** control in Claude Desktop on third-party (3P) places on a model's starting effort level, the amount of thinking Claude puts into each response. **Recommended** means Anthropic's recommended level, which each model starts at unless configured otherwise. **Default** means the administrator's `defaultModelEffort` or `maxEffort` setting determines the level. In versions before Claude Desktop 19.28495.1, the mark is always **Default**.